A refresh token in Sign in with Claude (beta) lets an app obtain new tokens for a user without another sign-in. Once it has expired, or once it has been replaced, a refresh with it fails with `invalid_grant`. An unlinked sign-in connection produces that identical error, so the code alone can't separate the cases. Because a later sign-in with offline access ends the earlier tokens, the app should store only the user's newest refresh token.